A hospice bought a Claude Enterprise plan last month, and its IT coordinator, Tomás, assumed that Anthropic's HIPAA agreement came along with the purchase. His director asks him to confirm it before the nurses are invited in.

Buying the plan was not enough. Standard Claude Enterprise plans do not include coverage under Anthropic's Business Associate Agreement (BAA) without action from a Primary Owner. Two things have to happen, and the organization's Primary Owner must do both:

1. Activate HIPAA compliance in the HIPAA-ready Claude Enterprise organization settings, under "Data and privacy."
2. Accept Anthropic's BAA, which can be done directly while activating HIPAA compliance in that same place.

If Tomás is not the Primary Owner, his next step is to find the person who is. Until that person completes both actions, the hospice's Claude Enterprise features are not covered under the BAA.